**Removing a link between Claude and Slack**

Before cutting a link between Claude and Slack, note the consequence: the account connection goes away, and past conversations are deleted within 30 days. Which screen to use depends on what is being removed. To stop Claude in claude.ai from using the Slack connector (available on Team and Enterprise plans), open **Customize > Connectors**, find **Slack**, and choose **Disconnect**. To unlink a Claude account from the Claude app in Slack, use **Disconnect** on that app's **Home** tab. The two are handled independently.